A portfolio manager receives a thick report on a company he has never held and wants to skip straight to the numbers. The report follows the layout in Task 5 (Report Assembly) of the initiating-coverage skill, part of the equity-research plugin in Anthropic's anthropics/financial-services repository, so its page ranges are predictable. Page 1 is the Investment Summary. Pages 2-5 carry Investment Thesis & Risks. Pages 6-17 are "Company 101", the background on the business, its management, products, customers, industry and competitors. Pages 18-30 hold Financial Analysis, which includes the historical review, projection assumptions and scenario analysis. He therefore reads page 1 for the rating and target price, then turns to page 18. A colleague who needs to learn what the company does would begin at page 6.